**Design note: who owns the loop in our bug-triage tool**

Our triage tool began as single requests to the Claude API and may grow into an agent. This note records which Anthropic tool fits each stage.

**Stage 1: experiments in a terminal.** We use `ant`, Anthropic's official command-line tool, which is meant for interactive use and shell scripting. It has typed flags and response transforms. Releases are at `github.com/anthropics/anthropic-cli`, and the latest is `2.24.0`.

**Stage 2: a service that summarizes one report per request.** A client SDK fits. The Python SDK (`anthropic` on PyPI, latest `2.25.0`) gives us a choice of sync or async clients, plus Pydantic models. The TypeScript SDK (`@anthropic-ai/sdk` on npm, latest `1.25.0`) supports Node.js, Deno, Bun, and browsers.

In both stages we own the control flow. The CLI, the client SDKs, and Anthropic's libraries all leave it to us to send every request and handle every response.

**Stage 3: multi-step investigation with tools.** Here we would rather not write the loop ourselves. Claude Code, the Claude Agent SDK, and Claude Managed Agents sit at a higher level and provide the agent loop, tool execution, and runtime. They differ in purpose and in where the agent runs:

- The Claude Agent SDK builds agents that run in a process we operate.
- Claude Managed Agents runs agents in Anthropic's managed infrastructure.
- Claude Code is an agentic coding tool, suited to delegating coding tasks, such as fixing a triaged bug, to Claude.

**Decision.** We ship stage 2 on the Python SDK. For stage 3, we choose between the Agent SDK and Managed Agents by deciding whether we want to operate the process.